An adjunct who supervises students in two areas of law wonders how an assistant could know which matters her clinic handles, how she reviews work, and which state's rules apply. In Anthropic's legal-clinic plugin (repository anthropics/claude-for-legal), the `/legal-clinic:client-intake` skill answers this with its first instruction: Claude is told to begin by loading one configuration file.

```
~/.claude/plugins/config/claude-for-legal/legal-clinic/CLAUDE.md
```

That file holds the clinic's practice areas, its intake templates (one per practice area if there are several), the supervision style, the jurisdiction, and the flag triggers. Since her clinic covers two areas, the file is where the skill looks for each area's template, and the rest of the intake workflow follows once it has been loaded.